**Recognizing a migration blocked by another transaction**

Another database transaction can hold up the schema migration during an upgrade of self-hosted Claude Managed Agents. Terminating that transaction throws away whatever it hasn't committed, so waiting for it to complete is the better choice where possible. The sign of this situation is a migration log that keeps printing either `the database ended a migration's wait for {lock}` or `a migration still waits for {lock}`.